When, which department, and why: these are the three details an organization sees about each occasion on which Anthropic personnel read its retained Claude Code or Messages API content. They appear in the organization's Compliance API Activity Feed, with a new entry for every read. That entry is an event named `anthropic_access`, and the Anthropic feature that puts it in the feed is Access Transparency.